**Bring the roles back before reusing a retired bucket**

An administrator who removed an Amazon S3 bucket's IAM roles and later wants the bucket for a workspace again must wait until the roles exist once more. Don't count on Enterprise Frontier Safeguards (EFS, in beta) to block the mistake. The save may succeed even when Anthropic can't write to the bucket. This happens on Claude Platform on AWS, and also when the roles have fixed names, because no check runs before the save for a formerly used bucket with the status **Draining**.